**Questions and answers on Anthropic's multi-agent coordination patterns**

*Who is the article for?*
"Multi-agent coordination patterns: Five approaches and when to use them" is a Claude Platform article dated April 10, 2026. It serves teams that have settled on a multi-agent system and must pick a coordination pattern. Whether to use multiple agents or a single agent at all was the subject of an earlier Anthropic post.

*What happened to the "verification subagent" pattern?*
That was the earlier post's name for what Anthropic now frames as generator-verifier, in which one agent produces output and another evaluates it. The broader framing reflects that the generator need not be an orchestrator. Anthropic describes it as the simplest multi-agent pattern and among the most deployed.

*What does a verifier check?*
In Anthropic's hypothetical system for emailing replies to customer tickets, the verifier compares accuracy with the knowledge base, compares tone with brand guidelines, and confirms that each issue raised is addressed. A failed check returns to the generator with feedback naming the exact problem.

*Which pattern does Claude Code use?*
It uses orchestrator-subagent. The main agent does its own coding, file editing and command running, and sends subagents into the background to search a large codebase or investigate independent questions. Every subagent works in a separate context window and returns distilled findings, so the orchestrator stays focused on the primary task while exploration runs in parallel.

*How does a teammate differ from a subagent?*
Persistence separates them. A subagent ends once it returns the result of its single bounded subtask. In the agent teams pattern, teammates survive across many assignments without being reset by the coordinator, building context and domain specialization that improve their performance.